Claude Meetings, the beta that lets Claude join video calls as a participant, is enabled differently on Anthropic's two supported plans. On Team plans, inviting Claude to meetings is available by default, and an admin can turn it off. On Enterprise plans, an admin turns it on, either for all of the organization or for part of it.